Leaving the permission setting off a memory store attachment in Claude Managed Agents gives the agent full ability to add, change and remove files in that store (a public beta collection of text documents kept between sessions). To prevent that, a developer restricts the attachment, and the strength of the restriction depends on the sandbox. In the cloud, the filesystem itself is read-only. On self-hosted sandboxes, the worker's `write`/`edit` tools and the upload path do the enforcing, and a `bash` command can still modify the local copy. The setting is `access`, either `"read_only"` or the default `"read_write"`.